# Decision guide: what to open and what to close in the Claude Code HIPAA settings example

The HIPAA settings example in the anthropics/claude-code repository supplies sample `managed-settings.json` and `managed-mcp.json` files. They are meant for an organization with the HIPAA configuration applied that wants to limit how session content can leave a developer's computer, and they take effect whether or not that configuration is in effect. Some parts of the sample start closed, and some names are left uncovered.

**Should MCP be off?** If so, deploy `managed-mcp-hipaa.json` as `managed-mcp.json` beside the settings file. Don't remove its `mcpServers` key.

**Have you reviewed any MCP servers or plugin marketplaces?** The settings file ships `allowedMcpServers` and `strictKnownMarketplaces` empty, and an empty list in either key blocks everything. Add the servers and marketplaces that you have reviewed.

**Have you reviewed any HTTP hook URLs?** Add them to `allowedHttpHookUrls`. This list also ships empty, but the README treats it separately from the other two: it is one of the lists that merge across scopes.

**Do your developers relocate configuration or use other variable spellings?** If they do, add coverage yourself, because the file's denies match exact names only. A relocated `XDG_CONFIG_HOME` isn't covered as shipped. Neither are npm's `npm_config_` variables, nor pointer variables such as `NPM_CONFIG_USERCONFIG` or `NETRC`.